The tax cost of a rebalance can be larger than its benefit, and an allocation that has drifted but remains inside its bands is fine as it stands. For near calls, the advisor is to be shown the breakeven. This guidance, summed up as "Don't rebalance for rebalancing's sake", is among the important notes of the portfolio-rebalance-review skill in Claude for Financial Advisors, a plugin from Anthropic.